A coding tutor looks things up on a framework's documentation site. One response holds three calls, the app fires them all at once, and Enter gets pressed before the search box contains any text.

Several member calls in one turn of the browser use tool (`browser_toolset_20260801`) form a batch action. This one clicks the search box, types and submits:

```json
[
  { "type": "tool_use", "id": "toolu_01D7FLrfh4GYq7yT1ULFeyMV", "name": "left_click",
    "toolset_name": "browser", "input": { "target": { "type": "ref", "ref": "ref_3" } } },
  { "type": "tool_use", "id": "toolu_01Ez4kLb1nQ2vXo8sJ9pWm3c", "name": "type",
    "toolset_name": "browser", "input": { "text": "install" } },
  { "type": "tool_use", "id": "toolu_01FkP8rTz6uYh2mNq4LsXw7v", "name": "key",
    "toolset_name": "browser", "input": { "text": "Enter" } }
]
```

The response shape matches parallel tool use, which makes the mistake easy. Execution is what differs: the application runs the blocks one after another in the order given, never concurrently, and stops at the first failure. Calls skipped after a failure still receive an error result.